Before handing his IT role to a successor, Tunde is writing a note on each tool the company uses. For the Claude app in Slack, he has only written "chat history" and suspects that's incomplete.

For each paired Slack workspace, Claude Tag stores these on Anthropic's side:

- Session transcripts of thread, channel, and direct-message work
- Memory, the notes Claude saves
- Routines, the scheduled and run-once tasks, with instructions and run history
- Workspace and channel scopes, with their custom instructions, version setting, and applied bundles and access
- Bundles, connectors, and credentials, which belong to the organization
- Account links between members' Slack and Claude accounts, with their tokens
- Artifacts, the pages a session published to claude.ai
- The installation credential the Claude app uses to read and post in Slack

This record is separate from the messages that stay in Slack.